`delivery_health` is a field of the `BetaTelemetryDestination` object in the Claude API's beta organization endpoints, the object that describes a registered OpenTelemetry collector endpoint. It holds the most recent delivery results for that destination. Inside it, the `traces` field, of type `BetaTelemetryDestinationSignalDeliveryHealth`, gives the most recent results of delivering spans to the destination.